From `low` at one end to `max` at the other, with `medium`, `high` and `xhigh` between them, a Managed Agents (beta) agent can be configured at five effort levels. On agent create, the chosen level is nested in the `model` config object alongside the model's `id`. The key is `effort`, and it accepts two spellings: the level as a string, or the object `{type: "<level>"}`.

```typescript
model: { id: "claude-opus-5-6", effort: "xhigh" }
model: { id: "claude-opus-5-6", effort: { type: "xhigh" } }
```